**Which Sonnet model arrived at $2/$10 per Mtok in Claude Code 2.1.284?**

A 1M context, pricing of $2/$10 per million tokens (Mtok), and $0.20/Mtok for cache reads: these are the figures that the Claude Code 2.1.284 changelog gave for the Sonnet model it introduced. The release also made that model the default Sonnet choice on the Anthropic API. It is Claude Sonnet 5.5, identified as `claude-sonnet-5-5`. The $0.20 rate should not be applied to other models, because cache-read prices vary by model.